No client event in Claude Managed Agents (beta) acts as a kill switch for a dynamic workflow run. A developer wiring a stop button might aim an interrupt at a busy thread of the run, but that has no effect at all. Aiming it at the primary thread, or omitting `session_thread_id`, does cut off the agent's turn, while the runs stay open. That turn-level stop is what `user.interrupt` does in a session with runs open.